**In the Level 2 workshop's fix exercise, a human still signs off on the change, right?**

That's right. The exercise called "fix with proof" in Anthropic's "Claude for Security Leaders, Level 2" workshop ends with a pull request that a person approves. Two things come before that approval. Attendees get a failing test, and they get a drafted patch that a separate agent reviews. So the patch receives an agent's review, and the pull request receives a person's approval. Like the rest of the workshop, the exercise runs as a guided browser simulation of the Claude Security plugin (beta) on a practice app.